Which file you edited decides how to apply a change to self-hosted Claude Managed Agents on Docker Compose. For server settings in `compose.config.yaml`, go to that file's directory and run `docker compose restart cma-server`. Don't trust its success alone, since it also succeeds when the server fails to start: look for `healthy` in the output of `docker compose ps cma-server`. For variable values in `.env`, restarting leaves the old values in place, so bring the stack up again with `docker compose up -d`.